**Is a bare IP address allowed for the SMTP server in self-hosted Claude Managed Agents, or does it have to be a DNS name?**

Both are allowed. The required setting `mail.host` (environment variable `CMA_MAIL__HOST`) takes either the hostname or the IP address of the SMTP server. The catch is the certificate: the one that the SMTP server presents must match whatever you write there. If it was issued only for `smtp.example.com`, use that name instead of the IP.

Two other rules cover the value. Leave the port out, because it has a separate setting, `mail.port`. And when you run on Docker Compose, write the full hostname, not a shortened form.

```yaml
mail:
  host: smtp.example.com
  from: cma-server@example.com
  recipients:
    - alerts@example.com
```